**What's the Helm prep step for an MCP tunnel upgrade, and what should make me stop?**

Render the chart to a file and inspect it. In the directory containing `values.yaml`, run this with the chart version and digest you verified for the new Claude Enterprise MCP tunnel release:

```bash
helm template mcp-tunnel \
  oci://us-docker.pkg.dev/anthropic-public-registry/charts/tunnel:<chart-version>@<chart-digest> \
  -n mcp-tunnel \
  -f values.yaml > rendered.yaml
```

Swap in your own install name if it isn't `mcp-tunnel`. Then read every `image` in `rendered.yaml`. Stop if any of them lacks a digest that you either verified or built for this release. Also stop if the install you named is a research preview install of chart 2, since chart 3 must not be deployed over it.